A landscaping contractor named Theo finished his March 2024 books last week and now can't remember what the files were called or where they landed on his computer.

He used the month-end-prep skill from Anthropic's small-business plugin, which follows a fixed naming rule for its close packet, the workbook and one-page summary that cover a month's books. Each filename carries the ISO 8601 year-month, written `YYYY-MM`. For March 2024 the two files are:

```
close-packet-2024-03.xlsx
close-packet-2024-03-summary.pdf
```

The first is the workbook and the second is the PDF summary. The default save location is the Desktop, so that is where Theo should look if he never named a folder. When a user specifies a preferred path, the skill's format reference says to save there instead.